**Q: I use Claude Code in fullscreen mode, and when I scroll back through the conversation there are empty gaps where earlier messages should be. Is there a fix?**

Yes. Claude Code's fullscreen rendering uses virtual scrolling, and you can switch that off with the environment variable `CLAUDE_CODE_DISABLE_VIRTUAL_SCROLL`. With the value `1`, Claude Code renders every message in the transcript. Blank regions while scrolling in fullscreen mode are the symptom this variable is meant for. On macOS, Linux or WSL, set it before you launch:

```bash
export CLAUDE_CODE_DISABLE_VIRTUAL_SCROLL=1
claude
```

A variable exported like this lasts only for that terminal session. To keep it for every session, add the `export` line to your shell's profile file, such as `~/.bashrc` or `~/.zshrc`.